A `session.error` event doesn't always end an agent's scripts in a Claude Managed Agents (beta) session with async tools. Many errors stop the agent while leaving its scripts open, and as long as scripts are open, the session is expected to stay `running`. To end those scripts, interrupt the agent.